# Review notes: a Claude Desktop on 3P managed configuration

A pull request proposes these keys for Claude Desktop on 3P (third-party deployments). The author says that tracing is already turned on in the project's Claude Code settings.

```json
{
  "otlpContentCapture": ["rawApiBodies"],
  "otlpAttrMaxChars": 15000000,
  "disableAutoUpdates": true
}
```

**Traces will not arrive.** `otlpTracesEnabled` ("Export traces", boolean, since 1.22209.0) sends OpenTelemetry traces to the collector, and it is missing. When `otlpEndpoint` is set, that key alone decides trace export for tasks and Code sessions; unset or `false` wins over user, project or managed Claude Code settings that enable tracing. Add `"otlpTracesEnabled": true`, and confirm that `otlpEndpoint` is set, since the key has no effect without it.

**The length limit is too high.** `otlpAttrMaxChars` caps captured content in characters. To keep whole `rawApiBodies`, choose a number just above the longest body rather than the maximum, because a cut request body drops its newest messages. Give the collector a request size limit a few times the longest body: it refuses oversized exports, and every event in a refused export is gone.

**Updates become our job.** `disableAutoUpdates` ("Block auto-updates", default `false`, since 1.2581.0) stops Claude Desktop from fetching updates at all, with no time limit. We must push new versions ourselves.

**Watch where values live.** If an MDM (device management) profile holds only app-behavior keys, the app ignores user or server values that could undo `disableAutoUpdates`, `installedUpdateEnforcementHours`, `autoUpdaterEnforcementHours` or `autoUpdaterIdleRestartHours`. Any such value that we use belongs in MDM.